**Q: We use the orchestrator to boot Claude Code runners on demand. I pushed a new image, but a few standby runners are on the old version. Should I just restart them?**

No, don't restart them. An on-demand runner's work order is single-use. A runner that's already up, including a standby runner that `--min-idle` started, keeps its version until it exits.

The way to upgrade on-demand Claude Code self-hosted runners is to read the changelog entries between your version and the new one, then change the image that your `spawn-runner` hook starts. That hook is what the orchestrator invokes to boot a runner, so each new runner gets the new version while existing ones finish on the old one. Self-hosted environments are in public beta on Team and Enterprise plans.